A strategy consultant has reviewed competitor write-ups from three junior colleagues, and each covers different ground: one is all pricing, another all recent news. He wants to know whether the `/competitive-analysis` command in the research-agent demo of Anthropic's claude-agent-sdk-demos repository follows a fixed structure. It does. The command file `research-agent/.claude/commands/competitive-analysis.md` sets out a five-part analysis framework, numbered in this order:

1. Company/Product Overview
2. Product/Service Analysis
3. Market Position
4. Recent Developments
5. Strategic Direction

Each part carries its own short list of topics. The framework moves from what a company is and sells, through its standing among rivals, to what has changed lately and where it is going.